An amateur football league uses an agent to build the season's fixtures. Twenty pitch-availability checks arrive in a burst, and the developer searches the event feed for whatever drove them, hoping to display the agent's plan to organisers. Nothing of the kind appears.

When a Claude Managed Agents session is created with async tools (`async_tools={"type": "enabled"}`), the agent writes scripts that call its tools, and Anthropic's servers run those scripts. No event shows a script, so a client has no such item to display or parse.

Each call that runs does have its usual events. For the league's own pitch checker, that means an `agent.custom_tool_use` event and the `user.custom_tool_result` that answers it; each call gets at most one result. An organisers' view can be built from these per-call events, and the client should answer each call when its event arrives.